**Q: Coordinator is maxed out on child threads. Will an advisor call still go through?**

It will. In Claude Managed Agents (beta header `managed-agents-2026-04-01`), each consultation with the advisor, the more capable model named in the `multiagent` roster, runs as a short-lived platform thread. These advisor threads are exempt from the concurrency bound on child threads, so a coordinator that is already at its child limit can still consult. You don't need to keep a child slot free for the advisor. The exemption concerns concurrency, not billing: the advisor thread has its own token usage, billed in addition to the primary thread's and counted in the session-level usage aggregate. Only the primary thread can make the call, since the specialists it spawns have no advisor.